**Q: We have a lot of people on Claude, and each of them has to sign in to every connector on their own. Can IT do this once for everybody?**

Yes. The feature is Enterprise-managed auth, an authorization and authentication model for connectors in Claude, offered on the Team and Enterprise plans. An admin authorizes a connector once for the whole organization and provisions access centrally, so people don't authenticate each connector individually. Team members inherit access automatically the first time they log in. The admin also chooses which roles receive the connector. Authorization runs either through your identity provider (IdP-managed auth, generally available) or directly through Claude (Claude-issued auth, in beta).